SCIM provisioning and Provisioning rules are both found on the Identity and access page of the tenant portal in Claude for Government. SCIM provisioning is where the directory connection, made up of a base URL and a secret token, is set up once for the whole tenant. Provisioning rules is where directory groups are mapped to organizations. Neither task is done on an organization's Group mappings page, which maps synced groups to seat tiers and roles for that organization's members.